**Which column do "bigger model" and "more effort" go in?**

*I'm sorting latency ideas for our Claude API research agent into a spreadsheet with two columns, paid and unpaid. A teammate suggested trying a larger model, and someone else a higher effort level. I think of those as quality settings, so I'm stuck.*

Put both in the paid column. When you try a larger model or a higher effort level as a way to cut latency, it counts among the levers that cost money. The same group holds fast mode, pre-warming, a longer cache duration, keep-alives, hedged requests and concurrent subagents. Before measuring either one, settle your cost limit and write down today's cost per task next to what the change would add.